**Q: Claude gave me a great outline while we were talking out loud yesterday. Is it gone now that the conversation ended, or can I find it somewhere?**

You can find it. Conversations in Claude voice mode (beta) are saved as textual transcripts of the audio exchange, and those transcripts go into your chat history just like conversations you typed. Open your chat history and look for yesterday's conversation to read what you and Claude said.

Because Claude lets you switch between text and voice within the same conversation, with earlier context carried over, you can keep working on the outline in that chat by typing or by speaking.